# How to Create a First CLAUDE.md with Claude Code

CLAUDE.md is the file that tells Claude about a codebase's commands, conventions, architecture and common mistakes. This procedure takes a repo from having no such file to having one the team shares.

**Before you begin.** There are no prerequisites. Have three things ready: the repo, Claude Code installed, and a single engineer with good knowledge of the codebase.

**Step 1: Generate a draft.** In Claude Code, inside the repo, run:

```
/init
```

Claude looks at what is in the repo and produces a starting CLAUDE.md from it.

**Step 2: Trim the draft.** The generated file is only a starting point. Cut it back to what someone joining the team would need on day one. Three categories stay:

- the build, test, and lint commands
- the conventions that matter
- the things Claude keeps getting wrong

**Step 3: Check the length.** The result should come in under a page. Claude reads the entire file when a session starts, so a stale line consumes context and gives nothing in return.

**Step 4: Commit it.** Put CLAUDE.md at the root of the repo and check it into Git. From then on, everyone on the team works from the same version, and edits to the file are reviewed the way code changes are.